The Claude for Nonprofits plugin helps manage funding through skills that span the work before and after a proposal. They can find funders, give a breakdown of any grant call, and draft proposals from the organization's own material. For follow-through, Anthropic lists meeting prep, thank-yous, and reports as further things the skills handle.